**Q: I matched on `product_surface == "cowork"` in the remote session list and got zero rows, though people use Cowork on their phones daily. What's the right value?**

Match on `cowork_remote`. The value `cowork` belongs to the Compliance API's local session endpoints, for Cowork in Claude Desktop on a user's machine. On remote sessions (Claude Enterprise only), `product_surface` identifies the product that created the session:

- `cowork_remote`: Cowork sessions in the cloud, including those started on claude.ai web or mobile and cloud runs of Cowork scheduled tasks.
- `claude_tag`: Claude Tag sessions started in Slack.
- `claude_projects`: sessions in the new projects experience.

The field is a string or `null`, so handle the null case, and pass through values that you don't recognize.